**Claude apps gateway: what reaches the organization's collector**

The Claude apps gateway, a self-hosted service between Claude Code clients and a model provider, sends usage telemetry to the organization's collector. That telemetry carries the developer's identity, token counts, and the model used. The gateway does not log or store prompt or completion content. Richer telemetry is a separate choice made for each destination: an organization can opt a destination into logs and traces, and those signals can include prompts, responses, commands, and file paths.